**Where input tokens go deep into a tool loop**

Under 1% uncached, 7% written to the prompt cache and 92% read from it: that was the input split, in a six-hour sample of Claude API traffic, for requests holding at least 25 earlier tool calls in one use case. Over the 14 days ending August 23, 2026, roughly 72% of that use case's organization-days, among agent loops using caching, reached a cache-read share of 80% or higher. Both figures describe coding agents in first-party production usage.